`ZoomMtg.BreakoutRoom.openBreakoutRooms` opens breakout rooms in the Zoom Web SDK and is configured by an `options` object. The Zoom plugin for Claude's Breakout Rooms reference shows six settings: `isAutoJoinRoom` (false lets participants choose), `isBackToMainSessionEnabled` (allows returning to the main session), `isTimerEnabled` (enables a countdown), `timerDuration` (in seconds, so 1800 is 30 minutes), `needCountDown` (shows the countdown) and `waitSeconds` (wait before auto-join).

```javascript
ZoomMtg.BreakoutRoom.openBreakoutRooms({
  options: {
    isAutoJoinRoom: false,              // Let participants choose
    isBackToMainSessionEnabled: true,   // Allow returning to main
    isTimerEnabled: true,               // Enable countdown
    timerDuration: 1800,                // 30 minutes (seconds)
    needCountDown: true,                // Show countdown
    waitSeconds: 60                     // Wait before auto-join
  },
  success: (response) => console.log('Rooms opened:', response),
  error: (error) => console.error('Error:', error)
});
```